**My understanding is that `screen-deal` in the anthropics/financial-services private-equity plugin spells out its own screening method in the command file. Correct?**

No, the command file is short and points Claude to a skill. In the private-equity plugin of anthropics/financial-services, `screen-deal` instructs Claude to load a skill named `deal-screening` and then make a quick evaluation of an inbound deal, measured against the fund's investment criteria. The instruction reads:

```
Load the `deal-screening` skill and quickly evaluate an inbound deal against the fund's investment criteria.
```

So the benchmark is the fund's criteria, and the pass is meant to be fast. The repository's README says its agents draft work for review by a qualified professional and do not make investment recommendations.